A support lead at an appliance maker watches an internal Claude assistant pull up a manual passage for each question and wonders how the system chose it. He asks the team what "best match" actually means.

The assistant uses retrieval-augmented generation (RAG), which retrieves relevant text and adds it to Claude's prompt. Manual passages are stored in a vector database as embeddings, which are vectors of numbers representing text, and each question is embedded as well. The application then makes a request that amounts to "Find the stored embedding that's closest to this user query embedding."

The database decides what is closest with cosine similarity, the cosine of the angle between the two vectors. The result is a number between -1 and 1, and a value near 1.0 means that the vectors point in nearly the same direction. The passage with the highest score is returned.